# Study cards: Claude Fable 5.1 and Claude Mythos 5.1 in a multi-model product

**Which model ID goes in the request?**
`claude-fable-5-1` selects Claude Fable 5.1, which followed Claude Fable 5 on September 1, 2026 for research, knowledge work, and long-running agentic coding. `claude-mythos-5-1` selects Claude Mythos 5.1, launched that day for Project Glasswing participants.

**Do their specifications differ?**
The launch gave both a default 1M token context window, 128k max output tokens, and always-on adaptive thinking.

**Where was Claude Fable 5.1 available?**
Five places: Claude in Microsoft Foundry, Claude Models on Google Cloud (Google managed), Claude Platform on AWS, Claude in Amazon Bedrock, and the Claude API.

**Can an organization on zero data retention use them?**
Only if Anthropic expressly authorizes it. Both require 30-day data retention, the same rule as Claude Fable 5.

**A conversation moves from Claude Mythos 5.1 to an earlier model. What happens to its thinking blocks?**
The API drops them on replay. Blocks from Claude Mythos 5.1 and Claude Fable 5.1 are preserved across turns only for the producing model or a newer one.

**How can effort change without changing models?**
Per-message effort, in beta, adjusts effort mid-conversation and preserves the prompt cache. Insert a `role: "system"` message with `output_config.effort` into `messages`, and send the `mid-conversation-output-config-2026-07-01` beta header. Later turns use the new effort.

**Which models and platforms had per-message effort?**
Claude Fable 5.1, Claude Mythos 5.1, and Claude Opus 5 had it on the Claude API from September 1, 2026, and on Google Cloud from September 3, 2026, with the same header.